**Q: Front-end dev here. When someone presses "Link your Claude organization," should my page send them straight to Claude, or does the server get involved?**

The server is involved from the start. In Linked billing (part of the Claude Platform OAuth beta), the browser sends that click to your product's back end, and the back end responds by redirecting the browser to Claude's approval page on `auth.claude.com`.

On that page the person signs in and approves your app, which works only if they have the Admin or Billing role in the customer's Claude organization. Next, `auth.claude.com` redirects the browser back with a one-time code, and the browser hands that code to your back end. Your page supplies the button; the sign-in and approval happen on `auth.claude.com`.